**Choosing a naming rule for an esports team's data servers**

An esports analytics bot reaches match data through several servers, labeled things like `stats:eu` and `Replay Archive`. Before moving to Claude Sonnet 5.6, the developer wants one naming rule that is safe.

With the MCP connector, which lists servers by name in `mcp_servers`, Claude Sonnet 5.6 rejects a name that is empty, too long or holds an unsupported character. The colon in `localhost:8080` is one such character, so `stats:eu` has the same flaw. The rejection is a 400 error that gives the limits.

Short names made of ASCII letters, digits, hyphens and underscores, such as `example-mcp` or `stats_eu`, need no change. A name outside that pattern, like `Replay Archive`, can be tested by sending Claude Sonnet 5.6 a request that lists the server.